**Agent updates in the road trip planner quickstart**

An agent update in Anthropic's road trip planner quickstart, made by editing the agent's file and re-running `./agents/setup.sh`, produces a new version of that agent, and new trips pick it up. The app has two agents: a planner and a reviewer listed in the planner's `multiagent` coordinator roster. Updating the reviewer has one extra effect, which is that the planner's roster is re-pinned as well.